**One request is enough when the awaited build completes**

Two calls need attention when a build finishes during a wait: the build call, which so far has only a result with `status: "running"`, and the unanswered `wait` call. A single request to the Claude Messages API covers both. Its new `user` message holds one `tool_result` block addressed to the `wait` call and a second block that repeats the build call's `tool_use_id` and contains the outcome. In async tools terms, the first block answers the wait call and the second is a late result.